**Would it be wasteful to pack our entire API reference and a big dataset into an Agent Skill, given that most requests need only a small part?**

It isn't wasteful. Reference files, data, and documentation bundled in a Skill sit on the filesystem and use no context tokens until Claude actually reads them. You can include complete API docs, extensive examples, and large datasets with no context penalty until they're accessed. The cost arrives when a file is read, so give files descriptive names and organize directories by domain or feature, which lets Claude load just what a task requires. `SKILL.md`, the main instruction file, should still be concise: once it's loaded, its tokens compete with conversation history and other context.